The JWT-SVID spec, which covers SPIFFE identities issued as signed JSON Web Tokens, defines `sub` as the workload's SPIFFE ID but mandates neither `iss` nor `iat`. That gap matters for Workload Identity Federation with the Claude API, because Anthropic requires both claims on top of `sub` and `aud`. Configure the SPIFFE issuer to populate them. With SPIRE, the `jwt_issuer` server setting provides `iss`, while `iat` is set automatically.